**Q: I always figured the thumbs buttons in Claude only fed some satisfaction metric. Can that feedback really be used for training?**

It can. For users of consumer Claude products (Claude Free, Pro and Max, and Claude Code used from those accounts), Anthropic may put thumbs up/down feedback to four uses, as permitted under applicable laws: analyzing the effectiveness of its Services, conducting research, studying user behavior, and training its AI models. Measuring how well the service works is therefore only one of the purposes. Before Anthropic uses the feedback, it de-links it from your user ID, such as your email address, and it doesn't combine the feedback with your other Claude conversations.